**CrashLoopBackOff on my runner pods. Are they failing to start?**

*Running Claude Code self-hosted runners as a Kubernetes Deployment. Pods show `CrashLoopBackOff`, so I assume they can't start. Also, do I need to build my own backoff?*

You don't need your own backoff. For a runner Deployment, the kubelet by default waits before restarting, and the wait grows on each restart up to a ceiling.

The status alone doesn't prove a failed start. A runner exits normally when it finishes its sessions and drains, and a runner that drains often can show `CrashLoopBackOff`. Read its output before concluding that it can't start. A failed start leaves a `[runner:fatal]` or `error:` line among the last lines of the previous run's output. Claude Code self-hosted environments are in public beta on Team and Enterprise plans.